anthropics/claude-code-playground, the GitHub repository where Anthropic's DevRel team shares Claude Code setups, skills and demos, is not accepting outside contributions yet. Issues and pull requests that come from outside Anthropic may be closed without review. The README refers readers to the repository's `CONTRIBUTING.md` file on this point.